When several agents share one session in Claude Managed Agents (beta), their activity is kept apart per agent. A developer who wants to follow what one particular agent did looks at the place where that agent works, which is called its session thread. Each agent in a multiagent session has one, and workflow runs also produce them.